After adding an extension to Claude Code, a machine learning researcher named Femi finds that Claude has new tools, and that a new server process is running on his computer. He didn't launch it himself.

An enabled Claude Code plugin can cause both. Claude Code connects to the MCP servers that an enabled plugin declares and gives Claude their tools. When one is a stdio MCP server, it runs as a process that Claude Code starts on Femi's machine. Claude Code also starts any language servers (LSP servers) the plugin declares. Both MCP and LSP servers run outside the Claude Code sandbox.

To see what his installed copy contains, Femi runs this in his shell:

```bash
claude plugin details <plugin name>
```

The printed `Component inventory` includes the MCP and LSP servers. The plugin's `.mcp.json` file shows each server's command or URL.